The Anthropic SDK for C#, developed in the GitHub repository anthropics/anthropic-sdk-csharp, gives C# applications access to the Claude API. Its documentation lives at platform.claude.com/docs/en/api/sdks/csharp. The repository's CONTRIBUTING.md file opens with a part titled "Contributing to documentation", which gives that address and names one way to propose edits: "To suggest changes, open an issue."